Knowing how a research result came about is often as useful as the result itself. In Claude, results saved together with a record of how each one was produced are a behavior of Claude Science, a beta feature for scientific research used at claude.ai/science. It is rolling out on Pro, Max, Ultra, Team, and Enterprise plans, where Team and Enterprise need an Owner or Primary Owner to enable it.